Linear's Claude Marketplace listing includes a capability titled "Find answers quickly." According to the listing, users of Linear, the product development system marked "Powered by Claude," can ask questions about ongoing work. The answers they receive are described as grounded in their team's workspace.